**I've been sizing our Claude cache lifetime from "time since the last response ended." A colleague says that's the wrong number. Who's right?**

Your colleague. A Claude prompt cache entry's lifetime is counted from the start of the request that writes or reads it, so time spent generating is already on the clock. The number to use when choosing between the 5-minute and 1-hour TTL (time to live) is the start-to-start gap between requests that share the prefix.

Suppose a response takes 3 minutes to generate and the user replies 3 minutes after it ends. Your metric reports 3 minutes and suggests that a 5-minute entry survives. The start-to-start gap is 6 minutes, so the entry has expired.